A streamed structured-output turn from Claude Opus 5.6 or Claude Sonnet 5.6 can finish on a tool call whose input is only partly there. Upgrading the Claude API SDK addresses older versions of the beta tool runner that could execute it, but some paths remain open in current versions: adding the turn via `setMessagesParams()` or `pushMessages()`, and calling `generateToolResponse()` / `generate_tool_call_response()`. A different case involves a call with complete input executing ahead of the stop, which can happen with the option `run_tools_eagerly` / `runToolsEagerly`.